A recipe-planning service is choosing data settings for a Claude Platform workspace. The developer's idea is to encrypt the data with the company's own key for now, see how it goes, and change the workspace to the **Legacy ZDR** setting later if the team prefers it.

That sequence doesn't work. A customer-managed key (CMEK) is a key held in AWS KMS, Google Cloud KMS, or Azure Key Vault that Anthropic uses to encrypt your data. On Claude Platform, a workspace with such a key attached can't switch to **Legacy ZDR**. Removing the key first isn't a way around this, because attaching a key is permanent and it can't be detached.

The developer therefore needs to settle the question before an Organization Admin saves the key on the workspace. If **Legacy ZDR** is still a candidate for that workspace, the key shouldn't be attached yet.